An organization that already holds an Anthropic commitment can put that commitment toward solutions that Anthropic's partners have built on Claude. The route for this is called Claude Marketplace, which Anthropic presents as part of the Claude Platform. The products come from the partners, and the existing commitment is what pays for them.